A `query` of 2 to 200 characters, an integer `limit` from 1 to 100 that defaults to 20, and an integer `offset` of at least 0 that defaults to 0 are the search arguments in Anthropic's mcp-builder example for MCP (Model Context Protocol) TypeScript SDK v2. A fourth, `response_format`, is `z.enum(ResponseFormat)` and falls back to markdown:

```typescript
enum ResponseFormat {
  MARKDOWN = "markdown",
  JSON = "json"
}
```

All four fields are documented with `.describe()` and grouped by Zod's `z.strictObject` as the `inputSchema` of the tool `example_search_users`.